**Q: If I define agents with the Anthropic Terraform provider, what ends up readable in state files and plan output?**

Your configuration does, in plain text. With the Anthropic Terraform provider, both Terraform state and plan output contain it, and that includes system prompts, tool schemas, memory content, and inline skill files.

Both need protection as sensitive data. The provider's docs point to HashiCorp's "Manage sensitive data" page (https://developer.hashicorp.com/terraform/language/manage-sensitive-data) for how to protect state and plans. Write-only arguments, whose names end in `_wo`, are handled differently: they are never stored in state, although a saved plan still contains any secret written in the configuration or passed through an ordinary variable.